**Stopping icon requests to Google from Claude Desktop on 3P**

An organization that handles protected health information should know that, from version 20.10192.0, Claude Desktop on third-party (3P) sends Google the main domain of each website that Claude cites or finds in a web search, in order to show its icon. Google receives something like `example.com` and never the page address. Intranet hosts and other names without a public domain are never requested. The requests are already off when the organization is HIPAA-ready and also uses the Enterprise Admin Console. For every other organization with such data, the way to end them is the managed-configuration key `disableNonessentialServices`, set to `true`.